Sponsorship coordinator Adaeze wants a dashboard showing every company with a booth at her organisation's virtual expo on Zoom Events, along with the sponsor levels on offer. Nothing on the dashboard needs to change any data.

Her developer checks the classic scopes reference that comes with the Zoom plugin in Anthropic's knowledge-work-plugins repository. According to it, the Zoom classic OAuth scope `zoom_events_exhibitors:read:admin` lets an app "View exhibitor information for an event". A scope is the permission the app asks for during OAuth authorization.

Three APIs are associated with this scope: Get an exhibitor, List sponsor tiers and List exhibitors. List exhibitors supplies the full roster, Get an exhibitor fetches one company's entry, and List sponsor tiers covers the sponsor levels. Creating, updating or deleting exhibitors appears under the separate exhibitor write scopes, which this dashboard does not need.